**We'd like our assistant to see what's in Honeybadger without being able to change anything. Does the official MCP server support that?**

Yes. When you connect Honeybadger's official MCP server, available as the Honeybadger plugin in the Claude marketplace, you can grant it one of two levels of access to your Honeybadger account: read-only or read/write. Read-only access fits a team that wants the assistant to look at errors and logs while leaving the account as it is. Read/write access is the other choice, for an account owner who also wants the assistant to make changes. The listing states the choice in a single line: "Grant read-only or read/write access to your account."